**Meeting follow-up in Claude for Financial Advisors**

Claude for Financial Advisors handles follow-up by turning a client meeting into three things: a note for the CRM (customer relationship management system), the follow-ups that the advisor committed to, and the opportunities that Claude heard. The advisor approves once. After that approval, Claude writes what was approved to the CRM. Anthropic presents this as a way to log the follow-up before the next meeting.